A tutoring app holds long math sessions on Claude Opus 5.6. On release day the developer plans to flip every session, including those halfway through a proof, over to Claude Fable 5.2.

Sessions in progress would lose something silently. Thinking blocks hold the model's earlier reasoning, and Claude Fable 5.2 can't read the ones Claude Opus 5.6 wrote. The API drops them and raises no error, so nothing fails visibly.

For a session that depends on its earlier reasoning, let it finish on `claude-opus-5-6`, and start new sessions on `claude-fable-5-2`. The opposite direction is safe: a conversation that switches from Claude Fable 5.2 to Claude Opus 5.6 keeps the reasoning. If the app later hands a Claude Fable 5.2 session to Claude Opus 5.6, the earlier work on the proof comes along.